Most tool-use traffic on the Claude API consists of calls into logic that belongs to one particular application: querying its database, making an HTTP call, writing a file. To give Claude access to such logic, a developer authors a schema for the operation, executes the operation when Claude calls it, and sends the results back. A tool built this way is called a user-defined tool.